**Why doesn't the compiler make me catch anything around Claude API calls?**

*My code using the Anthropic Java SDK compiles with no try/catch. I take it failed requests come back as some error value rather than throwing?*

They throw. When a request fails, the Anthropic Java SDK throws a subclass of `AnthropicException`. These exceptions are unchecked, which is why the Java compiler asks for neither a `catch` block nor a `throws` clause.

Causes include a connection failure and an error response from the API, so `AnthropicException` covers both kinds of failure. Add a `catch` for it where you want to handle a failed request. If you only want to handle error responses from the API, catch `AnthropicServiceException`, which each exception for an error response extends.